"Agent-configuration fields" is the scope of the post-creation limit in Claude Managed Agents (beta). Within that group, `tools` and `mcp_servers` can change on an existing session, whereas `model`, `system` and `skills` can be overridden only at create time with `agent_with_overrides`. The limit says nothing about the session's `title`, `metadata` or `budget`. Those three are handled separately, through session-update paths of their own.